Safety Cases in Enterprise Frontier Safeguards (EFS) are reviewed by whoever holds the customer's bucket. When the platform holds the bucket, the platform's team does the review. When the customer holds their own bucket, the customer reviews their own Safety Cases, and the platform can't respond to them. Even then, the platform remains its customers' contact for Safety Cases.